**The bearer token isn't where the person's details are**

Developers who expect to use a bearer token to learn about a user should look elsewhere in the beta sign-in with Claude flow. The token response does include one: `access_token`, typed `Bearer`, valid for `3600` seconds (1 hour) according to `expires_in`. It plays no part in sign-in. The person is identified by exactly one field, which arrives only when `openid` is among the scopes, and that field is `id_token`.